`ANTHROPIC_BASE_URL` has no effect on the SDK client for Claude Models on Google Cloud (Anthropic managed), and the client likewise ignores `ANTHROPIC_API_KEY` and `ANTHROPIC_AUTH_TOKEN`. Nor does it define a credential variable of its own. To point it at a credential through the environment, use `GOOGLE_APPLICATION_CREDENTIALS`, which belongs to Google's Application Default Credentials (ADC):

```bash
export GOOGLE_APPLICATION_CREDENTIALS=/path/to/key.json
```